**Q: Is lower latency always worth chasing? We embed Claude API calls in a weekend pipeline that labels old survey responses, and the output just lands in a warehouse table.**

Not when nobody is waiting on the result. That workload falls outside latency optimization altogether. It belongs with Batch Processing and with cost optimization, the `cost-optimize` workflow.

Two nearby cases are different. A job that must finish sooner is a latency problem, handled by running independent tasks concurrently (until rate limits bind) or packing several items per request (which changes what the model reads). And if the same codebase also serves an interactive path, profile and report that traffic separately from the weekend pipeline, because one blended number misleads.